**Q: I want to keep my custom subagents but block the kind that copies the whole conversation. Possible?**

Yes. The kind you mean is a fork, a subagent that copies the conversation so far instead of starting fresh. From Claude Code v2.1.302, Claude can start forks in a Claude Agent SDK application with nothing configured. To stop it, add an `Agent(fork)` deny rule.

Python:

```python
options = ClaudeAgentOptions(
    disallowed_tools=["Agent(fork)"],
)
```

TypeScript:

```typescript
const options = {
  disallowedTools: ["Agent(fork)"]
};
```

The rule denies only the fork subagent type. Other subagents, including the ones you defined in the `agents` option, still run.